**Reference card: MCP tunnels on Claude Platform and Claude Enterprise compared**

Two Anthropic products support MCP tunnels, and they differ in audience, status and access route. In both, the purpose is identical. A Model Context Protocol (MCP) server inside a private network has no address that Claude can reach, and the tunnel creates a path from Claude to that server.

| | Claude Platform | Claude Enterprise |
|---|---|---|
| Who or what uses the server | Apps and agents that you build with the Messages API or Managed Agents | Members of your organization who work in claude.ai |
| Status of MCP tunnels | Research preview | Available |
| How to get access | Request access to the research preview | Ask your Anthropic account team |

**Reading the table.** Start with the first row, because the place where the MCP server will be used decides the column. Software that your team writes against the Messages API or Managed Agents falls under Claude Platform. Colleagues using Claude in claude.ai fall under Claude Enterprise.

The second and third rows then tell you what to expect. A developer on Claude Platform is joining a research preview and must ask to be admitted to it. An organization on Claude Enterprise goes through its Anthropic account team.

**When both columns apply.** Each product needs its own access and its own tunnel. A team that wants one private MCP server in a Messages API app and in claude.ai follows both access routes and sets up two tunnels.